**My connection died halfway through a streamed reply while using the Python SDK's message thread helper. I thought it retried failures automatically. Why did nothing happen?**

A dropped stream isn't among the failures it handles. The helper for message threads (beta, Messages API; the server keeps the conversation briefly) replays the full conversation once on `thread_not_found`, `thread_already_continued` or `thread_continue_in_flight`, but it does not retry an interrupted stream. That recovery belongs to your code.

To re-send the interrupted turn, call the helper's send method with no messages:

```python
reply = thread.send()
```

Here `thread` is the object returned by `client.beta.messages.thread(...)`, available in `anthropic` 2.2.0 and later. The helpers in TypeScript, C#, Go, Java, PHP and Ruby work the same way through their own send methods.